**We're done using Claude Tag in one Slack channel. I'd like its data gone without disconnecting the whole workspace. Can I do that, and does it catch everything?**

You can remove the channel's scope. Choose `Remove this scope` in the `⋯` menu on the channel's page, if the menu lists it. That deletes the channel's transcripts, memory, routines and published artifacts.

It doesn't catch everything. Notes that the channel's sessions saved to shared workspace memory remain, and so do transcripts in other channels. Disconnecting the workspace does delete those. Neither control touches the pages, tickets and pull requests that Claude Tag created in your connected tools, which you clean up in those tools.